Can a removed scope be turned back on later? In Linked billing, a beta feature of Claude Platform OAuth, the answer is no for one of them. An admin editing an older app on its **Permissions** tab in the Claude Console might take off the deprecated billing scope as an experiment and expect to restore it afterward. The removal is final, and the app can't regain the scope. The scope in question is `org:billing_attribution`, which predates `billing:attribution`.